**Design note: two features that relay through `pivot.claude.ai`**

Every Claude for M365 add-in is served from `https://pivot.claude.ai`, an Anthropic server. For users signed in with a Claude account, that server also carries traffic for two features, dictation and PowerPoint icon search, each with a different final destination.

*Dictation.* While the user speaks, the add-in streams the audio through `pivot.claude.ai` to Anthropic's transcription service. The transcribed text comes back along the same route. Both the relay and the destination are Anthropic's.

*Icon search in PowerPoint.* When Claude looks for an icon in Microsoft's icon library, Claude writes the search words, and they pass through `pivot.claude.ai` to Microsoft's icon service. Here the destination is Microsoft. Two properties of the request matter:

- It carries neither the user's account nor the user's email address.
- Its wording is requested but not enforced. The add-in asks Claude for a single noun, such as "chart", and places no limit on what Claude writes. The words that reach Microsoft can therefore reflect the conversation or the presentation.

*Availability of icon search.* Third-party platform deployments, in which the add-in uses the organization's own Vertex AI, Bedrock, Azure, or gateway endpoint, do not have icon search. Earlier versions of the add-in did offer it in those deployments, so someone on a third-party platform may remember using a feature that the current add-in does not provide there.